List cursors for the Claude Enterprise Compliance API local session list, the `next_page` tokens passed back as `page`, should be used to finish a full walk within 24 hours of its start. An older cursor is not rejected. It is re-evaluated against the current retention boundary, however, so the walk can skip sessions whose oldest retained activity is close to aging out of the retention period.